**Identity verification on Claude: purpose and responsibility**

Identity verification on Claude is the process by which Anthropic confirms who is using the product. Anthropic's starting point is that handling powerful technology responsibly requires knowing who has access to it. Verification serves three ends: it helps prevent abuse, it supports enforcement of Anthropic's usage policies, and it lets Anthropic comply with legal obligations.

The process comes in two forms, identity verification for individuals and business verification for people acting on behalf of an organization. Anthropic is rolling both out for a few use cases. A verification prompt might appear when a user accesses certain capabilities, during Anthropic's routine platform integrity checks, or as part of other safety and compliance measures. Since routine checks are among the triggers, a prompt can appear without the user having requested a new capability.

Anthropic is the data controller for the verification data, which means that Anthropic sets the rules for how the data is used and how long it is kept. Its fraud prevention partners work under contracts that restrict them to using the data to provide and support verification and fraud prevention. Those contracts also require the partners to protect the data with industry-standard security controls.

Two limits shape what is collected and what happens to it. Anthropic asks for the minimum information required to verify identity, and it does not use identity data to train its models. The data is used solely to confirm who the person is and to meet Anthropic's legal and safety obligations. Anthropic's Privacy Policy gives the full details on how it handles personal data.